`pause_turn` is a `stop_reason` that the Claude Messages API may return when a request uses server tools, such as web search, and the server-side sampling loop reaches its iteration limit. That limit defaults to 10. To continue, add the paused response to the messages unchanged and send the request again, as in this Python snippet. Requests that enable Resumable Messages (beta) use a resumption token instead.

```python
if response.stop_reason == "pause_turn":
    messages.append({"role": "assistant", "content": response.content})
    response = client.messages.create(
        model="claude-opus-5-6",
        max_tokens=4096,
        messages=messages,
        tools=tools,
    )
```